Putting a Claude Managed Agents agent inside a chat product involves letting the product serve as the interface, handling a session as a conversation, and resuming that session later. One Anthropic cookbook shows all three using Slack. In it, the CSV-to-report data analyst agent sits behind a bot: an @mention with a CSV attached starts the work, and each reply carries the session forward. This cookbook is called slack_data_bot.